**Is there a checklist for matching a Claude model to a workload?**

Anthropic's July 24, 2026 model selection article recommended four questions.

1. How hard is the task? A more capable class is appropriate if it typically takes a lot of time, involves multiple steps, or is previously unsolved.
2. What are the latency needs? Sonnet is often the best choice for high-frequency customer-facing workloads.
3. What are the access constraints? Mythos is available only to organizations under Project Glasswing, and not all organizations make all model classes available to all roles.
4. What are the unit economics? Higher production volumes may suit lower classes, particularly if evaluations show those tasks are completed satisfactorily.